Spare hardware in the office led a mapping startup to host its agent's environment itself. The next project is a nightly job that reads the tile renderer's GitHub repository along with an uploaded style guide, and the developer intends to point it at the same in-house environment.

That plan needs one change. A scheduled deployment in Claude Managed Agents (beta, header `managed-agents-2026-04-01`) runs an agent on a cron schedule and can carry resources for each session, but `file` and `github_repository` resources need a cloud environment. Neither type is available to a deployment that targets a self-hosted environment, so this job's `environment_id` has to identify a cloud one.

The in-house environment remains usable for other deployments. Those can attach `memory_store` resources, provided an SDK worker is used and the stores are attached through the API or SDK.